**Q: Apart from transcripts and credentials, what easy-to-miss files does a reset of Claude Desktop on third-party leave on a machine?**

Two kinds often get overlooked when resetting Claude Desktop on third-party (3P). The first is memory dumps that Windows made, which the reset steps don't delete. The second applies to Claude Desktop 20.24353.0 or later: files that users add to a project can be stored in a `Claude/Projects` folder that the app created inside an allowed folder. That location is separate from the `~/Claude/` user-files folder that a reset deletes, so those project files stay where they are. Remove both kinds separately if you want them off the device.